**Say agent A delegates to agent B and I update B. Does A's behavior shift underneath me?**

No. In Claude Managed Agents (beta), agent A names B in a `predefined_agents` list, under either `subagents` or `workflows` in its `multiagent` block, and that entry points to one particular version of B. Updating B produces a new version of B when its configuration changes, but it doesn't modify A or any other agent that lists B. A goes on referencing the version it had.

When you do want A to delegate to the newer B, update A itself so that its list references the new version. The list you send replaces the stored one, so include A's other entries too.